**Q: What does an MCP request return when it worked but there's nothing to send back?**

The Model Context Protocol (MCP) 2026-07-28 schema names that case `EmptyResult`: a result that indicates success but carries no data. It is defined simply as a `Result`:

```ts
type EmptyResult = Result;
```

An empty result is a success and should not be read as a failure. In the same schema, a successful response is a `JSONRPCResultResponse`, whose required `result` field has the type `Result`, so the field is still present when there is no data. Failures use a different type, `JSONRPCErrorResponse`, which carries an `error` field instead.